Most of Tomasz's day as an event planner is split among a browser full of venue sites, Word and Excel files, and his team's Slack channels. He would rather not copy text into a separate window each time he wants help.

Anthropic's product overview says Claude works on the web, on desktop and on mobile, and also directly inside other apps. Three integrations match Tomasz's day. Claude in Chrome puts Claude inside the Chrome browser, ready wherever he browses. Claude for Microsoft 365 puts it inside the Microsoft 365 apps he already uses. Claude Tag lets him work with Claude directly in Slack, and it is available on Team and Enterprise plans. When he is away from his desk at a venue, he can use Claude on his phone.